**Correcting Claude Tag's meeting notes in the thread**

Claude Tag accepts corrections to its meeting notes from anyone in the thread. A plain reply is enough, for example one saying that an action item belongs to a different owner or has a different date. Claude then updates two things to match the correction: the ticket it filed in the tracker and the page where it published the notes.